Encryption keeps a customer's team from reading the stored copy of a platform's prompts and instructions, even though that copy sits in the customer's own bucket. Some of the same text still reaches the team by another route, because the bucket also holds Safety Cases and Transcripts (readable copies of prompts and responses) that the team can open. For a business serving customers with Claude through Enterprise Frontier Safeguards (EFS), the encrypted copy is called Sealed Safety Data.